A `global.` prefix, or a regional one such as `us.`, marks an inference-profile model ID, and that is the form a Bedrock example in a Claude SDK uses. For SDK examples in general, the contributor picks either a current model ID or its generated constant. Both conventions are listed under the heading on models in CLAUDE.md, the contributor file of the anthropic-sdk-typescript repository, among the rules shared by the Claude SDKs.